**Q: I checked an environment through `anthropic_beta_environment`, and PyPI isn't in `allowed_hosts`. So with limited networking it definitely can't reach package registries, right?**

Not necessarily. In the Anthropic Terraform provider's `anthropic_beta_environment` data source, the limited networking policy (`config.cloud.networking.limited`) has two Booleans that permit access beyond the `allowed_hosts` array. `allow_package_managers` permits outbound access to public package registries (PyPI, npm, etc.) beyond those listed in `allowed_hosts`. `allow_mcp_servers` permits outbound access to MCP server endpoints configured on the agent, again beyond those listed in `allowed_hosts`. To answer your PyPI question, read `allow_package_managers` as well as the host list. For MCP endpoints, the permission covers those configured on the agent.